If a Claude Messages API request starts returning a 400 error after thinking is turned off, and the model does support the chosen `thinking.type` value (`"disabled"` or `"between_tools"`), a conflicting option is one possible cause. Two options can't be combined with thinking off, and either is enough to trigger the error. One is thinking block clearing, and the other is the `block_binding` field that belongs to preserved thinking.